**One word, two different records**

The term "work order" is used by two systems in a plant for records that are not the same thing: one belongs to production and the other to maintenance. Because the shared word covers distinct records, Claude for Manufacturing gives each kind its own field and its own name whenever data passes between skills. This is a requirement of the plugin's handoff contracts in `shared/contracts/`.